**What names and tags does the `cma-sandboxes` chart expect once I host the images in my own registry? We also pin digests.**

For this Helm chart, which runs per-session Claude Managed Agents (beta) sandboxes on Kubernetes, push two images named `cma-dispatcher` and `cma-sandbox`. Both carry the chart's version as the tag, so a chart installed with `--version 0.1.2` needs images tagged `0.1.2`.

The steps in order:

1. Build both images, the dispatcher as well as the sandbox, from the repository at the release's tag. The Install section of the install guide in `anthropics/anthropic-cli` on GitHub has the commands.
2. Push them under those names.
3. Set `image.registry` to your registry.

Since you pin digests, replace the pinned values with the digests of the images you built.